# What happens when fields are left out of a `github_repository` entry

Claude Managed Agents (reached through the SDK's `client.beta` namespace) mounts GitHub code as a session resource. The shortest valid entry has three fields, shown here in Python:

```python
session = client.beta.sessions.create(
    agent=agent.id,
    environment_id=env_id,
    resources=[{
        "type": "github_repository",
        "url": "https://github.com/owner/repo",
        "authorization_token": os.environ["GITHUB_TOKEN"],
    }],
)
```

| Omitted field | Result |
|---|---|
| `mount_path` | The clone goes to `/workspace/<repo-name>`, here `/workspace/repo`. |
| `checkout` | The repository's default branch is checked out. |
| `type`, `url` or `authorization_token` | No default exists. All three are required. |

**Overriding the revision.** `checkout` accepts two shapes. `{"type": "branch", "name": "..."}` selects a branch, and `{"type": "commit", "sha": "..."}` selects one exact commit. The key differs between them: `name` for a branch, `sha` for a commit.

**Overriding the location.** Setting `mount_path` names the directory that receives the clone.

**Supplying the token.** `authorization_token` holds a GitHub Personal Access Token that has access to the repository. API responses never echo it, so an application that needs the value again must keep its own copy.

With only the three required fields, the platform still does the full setup. It clones the repository into the session container during initialization, so the files exist before the agent begins executing. From then on the agent reads, edits, commits and pushes by running `git` through its `bash` tool. Repositories are also cached, which makes a later session on the same repository start faster.